**Q: I'm new to this. I enabled extended thinking and usually I can read Claude's reasoning, but one response came back with a "redacted" block and nothing readable. Did I break something?**

A redacted block is a known part of how extended thinking works in the Claude API. Normally the response has a thinking block with readable reasoning text ahead of the final answer. Sometimes Claude returns a redacted thinking block in its place. This happens when Claude's thinking process gets flagged by internal safety systems.

The reasoning is still in there, but in encrypted form, which is why you can't read it. Since these blocks can turn up when extended thinking is on, your application should handle redacted responses gracefully without crashing.